**Glossary: MCP terms from Anthropic's April 22, 2026 article on production agents**

**Client and server.** In the Model Context Protocol (MCP), the server securely exposes a range of capabilities. The client, an AI agent, orchestrates those capabilities and manages context.

**Code orchestration.** This server pattern serves APIs with hundreds of distinct operations, like those of AWS, Kubernetes or Cloudflare. A thin tool surface accepts a short script written by the agent, runs it in a sandbox against the API, and returns only the result. Anthropic points to Cloudflare's server, where `search` and `execute` cover ~2,500 endpoints in roughly 1K tokens.

**Directory.** Anthropic said its directory held over 200 MCP servers. It also said millions of people used MCP with Claude daily, and that the protocol underpinned Claude Cowork, Claude Managed Agents, and channels in Claude Code.

**MCP Apps.** The protocol's first official extension lets a tool return an interactive interface, such as a dashboard, chart or form, rendered inline in the chat. It is supported in Claude.ai, Claude Cowork and many other AI tools. Anthropic reports that servers shipping such apps tend to have meaningfully higher adoption and retention than text-only ones.

**MCP SDKs.** Their monthly downloads had recently surpassed 300 million, Anthropic reported, against 100 million at the start of the year.

**Tool search.** With this client-side form of progressive disclosure, tool definitions are not loaded upfront; the agent searches the catalog at runtime for what it needs. Anthropic's tests showed it tended to reduce tool-definition tokens by 85%+ while selection accuracy stayed high.

**Vaults.** This Claude Managed Agents feature holds a user's OAuth tokens, registered once and referenced by vault ID at session creation. The platform injects and refreshes credentials for each MCP connection, which removes the need to build a secret store or pass tokens per call.